**Thirty days, counted from creation**

A user runs a sales analysis through programmatic tool calling on the Claude API, leaves for an hour, and then asks a follow-up question. The code execution container went idle long ago, yet the follow-up can still use it, because a request carrying the container ID brings it back. That holds for 30 days measured from when the container was created, after which it has expired. The mechanism that covers the idle time is the checkpoint, taken after about 5 minutes without activity.